An IT administrator keeps an internal help page for Claude Code. It quotes an error and tells staff to contact him, but newer screenshots show different text. The wording depends on the version. Before Claude Code v2.1.302, the full message read:

```text
/feedback is disabled by your organization's policy. Contact your organization admin to enable it.
```

The current full message instead says to open an issue at https://github.com/anthropics/claude-code/issues and warns that issues are public.

The causes changed too. Before v2.1.319, an earlier refusal of a report by the feedback service didn't produce this message. From that version on, a refusal can make `/feedback` and `/bug` show it for seven days on that machine, in addition to the organization policy cause. He adds a step asking staff to run `claude --version` before he diagnoses anything.